**I can't get the Sales plugin in Claude Cowork. Am I blocked from making account briefs?**

Our admin controls plugins and the Sales one isn't available to us yet. I assumed I have to wait.

**Answer:** You don't have to wait. The Sales plugin is optional for an account brief in Claude Cowork. If your admin manages plugins and this one isn't available yet, skip it and write an ordinary prompt that names the account, the sources and the sections you want. That prompt works without the plugin.

The plugin itself covers more than briefs. It helps with prospecting, crafting outreach, building deal strategy, preparing for calls, managing your pipeline and writing personalized messaging. It ships with prospecting skills such as /account-research as a starting point.